**Our designers export WebP, plus the odd GIF. Do I convert everything to JPEG before Claude sees it?** *An old script of ours does that conversion, and I'd love to delete it.*

For those two formats, you can drop the conversion. The Claude Messages API supports four image media types, and both of yours are on the list:

- `image/jpeg`
- `image/png`
- `image/gif`
- `image/webp`

When you send a file as a `base64` source, meaning that the encoded bytes travel inside the request, set `media_type` in the image block's `source` to the matching value. A WebP banner gets `"media_type": "image/webp"`, and a GIF gets `"media_type": "image/gif"`. Keep a conversion step only for files in a format outside these four types.